Bubble had two pieces of work under way at the time of Anthropic's Claude case study on the no-code platform. It was integrating its app debugging tools with Claude so that users could fix logic bugs directly. It was also adding multi-modal features, such as sharing app screenshots to iterate on generated user interfaces.